gVisor is what each session pod runs under in the `cma-sandboxes` Helm chart for Claude Managed Agents (beta). The pods also sit behind the chart's network policies, and every pod has a filesystem and resource limits of its own. The cluster has to be prepared before you install: it needs nodes that run gVisor, a network plugin that enforces NetworkPolicy, and the Agent Sandbox controller. On Google Kubernetes Engine (GKE), the Agent Sandbox add-on fills the controller requirement.